"Which of these records belong to our habitat-redesign project?" asks a developer at an aquarium, looking at a dump of Claude Enterprise cloud sessions and guessing from timestamps.

No guessing is needed. In the Compliance API's remote session list (`GET /v1/compliance/apps/sessions/remote`), a project in the new projects experience runs its conversation and each thread as one or more remote sessions. Those records contain these fields, among others:

```json
{
  "agent_id": null,
  "product_surface": "claude_projects",
  "claude_project_id": "chan_01Hq7ZkXw3Tn5vB8mRc2LdPy"
}
```

`product_surface` names the product that created the session, and `claude_project_id` holds the project's ID. The `user` object identifies the project's owner, while `agent_id` is `null`. Since a single thread may span several sessions, session counts are not thread counts.

One overlap deserves attention: a thread running on a user's machine can also be returned by the local session endpoints, and no field ties that local record to the remote one.